Reading cached input on Claude Sonnet 5.6 costs $0.10 per million tokens, which is 5% of the $2 charged for ordinary input on that model. Putting tokens into the cache costs more than ordinary input: $2.50 per million for the 5-minute duration and $4 per million for the 1-hour duration. Those three rates are the prompt caching prices for `claude-sonnet-5-6`; the read share differs on some other Claude models.